A Go shop building a Claude-powered shipment-status assistant has no JavaScript runtime and plans to dump eval scores into a single CSV with folders named after each experiment.

Writing the eval runner in Go is fine under the Claude API skill's workflow, but its output has to match what the skill's `runner-scaffold.mjs` would produce:

- `results.jsonl` rows with per-case scores, perf and tags
- one transcript per case and repetition at `traces/<id>_rep<k>.json`
- `errors.jsonl`
- variant directories named exactly `baseline` or `v<N>`, such as `v1` and `v2`

Field names follow the skill's field reference, `shared/evals/report/SCHEMA.md`. The directory names are strict: the skill's report builder silently ignores a folder like `variant_a`, so a descriptive label goes in the first line of that variant's `change.md` instead. The Go runner also keeps the scaffold's properties, including its harness-integrity gate.